Engineers who want to investigate their production systems in plain English, working from live observability data, can do so inside Claude. Querying that data, triaging an incident and analyzing telemetry are the three tasks the listing advertises. The integration that provides them is the New Relic connector, which appears in the Claude marketplace with an "Add to Claude" button and connects Claude to New Relic.